`web_tools.allowed_domains`, `web_tools.blocked_domains` and `web_tools.max_content_tokens` are the settings that place server-wide limits on web access in self-hosted Claude Managed Agents. After they are added and the change is applied, they bind every agent on the server. Each one also has a side effect: adding any of the three turns on the web tools, `web_search` and `web_fetch`, which are otherwise off by default.